Per-session and per-request facts belong outside both `system` and the opening message when a Claude API model with preserved thinking (Opus 5.5+ and Claude Fable 5.2 among them) must keep its earlier `thinking` blocks valid. The category covers date and time, the user or account line, working directory, environment, instruction files only the developer controls, feature flags, and model and client version. State them once in the first user turn, or in a `role: "system"` message appended after it. After that, append a message describing only what changed:

```json
{"role": "system", "content": "Primary working directory: /repo/worktrees/x (was /repo)"}
```